Priya leads a small engineering team at a logistics company. They want to add a text-generation feature to their shipment dashboard, but they haven't settled on a model, and nobody wants to build and maintain a separate integration for each AI company they might try.

Amazon Bedrock fits this need. It is a fully managed service that offers a choice of high-performing foundation models (FMs) from leading AI companies, and Anthropic is one of those companies. All of these models are reached through a single API. Priya's team can therefore write their integration against the Amazon Bedrock API, use Anthropic's Claude models through it, and reach foundation models from other leading AI companies through that same API.